A new project manager at an insurer is told to help "update the old policy system" and finds that colleagues mean different things by it. One wants new servers, another wants new code, and a third wants to buy a product.

All three fall under COBOL modernization as Anthropic's article on the subject defines it: the process of updating legacy COBOL applications by rehosting them on new infrastructure, refactoring the code, rewriting it in a modern language like Java, or replacing the system entirely. Whichever route is taken, the decades of business logic embedded in the applications are preserved. The article also tells her where the budget pressure comes from. Cost has historically been the barrier, and understanding what the code does is the most expensive step.